**Another generated test case for the same template**

The Claude Cookbook recipe "Generate synthetic test data for your prompt template" (August 2024) shows what happened when another test case was generated for its customer support template. With the Python notebook set to `claude-sonnet-5-5`, the new case was still about Acme Corporation, the company the template's chatbot serves. Both variable values changed, however: the customer's question (QUESTION) was different, and so was the knowledge base of policies (DOCUMENTS) that the bot is given to answer from.